The ad-manager skill's ad copy reference, part of Anthropic's Small Business plugin, tells Claude to watch ad platform rules. It names three kinds of content that it says are restricted on most platforms: personal attributes, health claims, and before-and-after imagery. The cost it cites for getting this wrong is time, noting that a rejected ad wastes days.